**Worked example: taking a connector's sign-up from internal use to review**

A team runs a listed connector and wants Claude to offer **Continue with Claude** when people add it. This is sign-up from your connector, part of signing in with Claude, which is in beta. Their OAuth app has **Who can link** limited to their organization, and Anthropic hasn't approved it.

An outside tester tries it, and Claude's approval page says she can't sign in to the app. She is outside the team's Claude Console organization, so the remedy is to open the app to other people. An approved app would admit anyone within a few minutes, but this one will admit only test users until Anthropic approves it. Members who aren't test users would lose sign-in, so the admin adds six engineers as test users in the same save, within the limit of 10.

The outside tester still fails, and **Who can link** now reads **Test users only**. Adding her email address to **Test users** resolves that.

After testing each connector, the admin starts to publish the app. The Console displays **Include your connectors**, which accepts up to 10 connectors whose servers use the app's client ID and submits them right after the app. Because Anthropic could then enable the dialog box immediately on approval, the team includes its connector only after confirming it can show the sign-in button to everyone at **Active** status. Had the app already been in review, **Submit for review** under **Connectors** on **Settings**, if available, would have added it from the default workspace.

Afterward they check the connector's own status, since Anthropic can approve the app alone.